**Permissions needed before adding your own key**

*Q: I'm a developer on our Claude Console account and was asked to hook up our encryption key. Can I do it myself, or is something else required?*

Two things must be in place to attach a customer-managed key (CMEK), the key your organization holds in its own key management service.

First, your role: attaching keys requires Organization Admin. The exception is Claude Models on Google Cloud (Anthropic managed), where you need `roles/claude.admin` instead.

Second, your organization needs access to customer-managed keys, which comes through Enterprise Frontier Safeguards (EFS, in beta) or Enterprise Data Controls. If you lack the role, an admin who has it needs to do the attachment.